**How would you build an org-wide map of which Slack channels get which Claude Tag connectors and repositories?**

Build it from Bundles, the named sets of access that hold things like connectors and repositories. In the Claude Tag API (beta, Claude Enterprise only), call List Bundles, then list the targets of every Bundle, reading all pages. In the Python SDK, the per-Bundle call is:

```python
import anthropic

client = anthropic.Anthropic()

targets = client.beta.organization.claude_tag.bundles.targets.list(
    "capp_011CZkZjLP1cWxj5EtMmdgbq"
)
```

Next, join the targets to your workspace and channel lists. An `slch_` ID on a target matches one channel. An `slws_` ID matches a workspace, and the Bundle should be recorded against that workspace's channels too. Complete the map by checking claude.ai for access the lists omit.